**Q: I assumed MCP was a one-way pipe that just feeds data into a chatbot. Where does it sit in the overall picture?**

It isn't one-way, and it isn't only for chatbots. MCP (Model Context Protocol) is the standardized protocol in the middle of two groups. On one side are AI applications: chat interfaces, IDEs and code editors, and other AI applications. On the other side are data sources and tools: data and file systems, development tools, and productivity tools. Data flows in both directions on each side, so it moves back and forth between the AI applications and MCP, and likewise between MCP and the data sources and tools.